Stored files and available skills are separate outcomes of a plugin upload in Claude Enterprise. The Plugins API can keep the files you sent while it is still unable to offer the plugin's skills to the organization's members. The response in that situation has status `503`, so the status alone does not show that the upload was lost. Check `error.details.error_code`: the value `registration_pending` confirms that storage succeeded and that the skills have not yet reached members.